Seconds, quality and cost figures do not say how a latency lever was measured. When many changes to a Claude API workload are compared on an eval in a measured search, a reader also needs the route that produced each measurement and, where the lever is a trade, what it sacrifices. Both details are written in the Note column, the fifth and final column of the search's options table.